"View the latest news - Bekijk het laatste nieuws" is a bilingual tagline in the Claude marketplace, with the English phrase first and the Dutch phrase second. It heads a listing that presents its description in both English and Dutch as well, for a connector that says it answers news questions in Claude using the best of nos.nl. The listing belongs to the NOS connector.